**Q: Mythos Preview ignored the cache marker on my 1,200-token instructions. Same story on the Fable and later Mythos models?**

No. Mythos Preview is the outlier, with a minimum cacheable prefix of 2048 tokens. Your 1,200 tokens fall under that, so the `cache_control` marker created no entry and produced no error.

Six related models start caching at 512 tokens: Claude Fable 5, Claude Fable 5.1, Claude Fable 5.2, Claude Mythos 5, Claude Mythos 5.1 and Claude Mythos 5.2. A 1,200-token prefix clears that bar on each of them. Check the prompt caching docs for those 512-token values before building on them. To confirm on a live call, look at `cache_creation_input_tokens`, which stays at 0 when the prefix is too short.